**Q: Newbie here, so sorry if this is obvious! If Claude refuses partway through a long turn that I've been resuming, can a different model step in?**

Yes, that fallback exists. In Resumable Messages, a Claude API beta (header `resumption-2026-10-08`) where one turn can span several requests, another model can take over a turn that was refused.

Look at two fields on the response. `stop_reason` is `refusal`, and `stop_details.resumption` can have the type `available_on_other_model`, the type used at refusals. It's separate from `available`, the type that carries a token for an ordinary resume, so give it its own branch in your code. Leave room for unknown values too, because new types can be added.

One warning matters for agents: don't run any tool calls from the refused response. Anthropic's guide to refusals and fallback with Resumable Messages explains the takeover itself.